Reachability from Anthropic decides whether a Model Context Protocol (MCP) server can be attached to a Claude Managed Agents (beta) agent in one particular way. If Anthropic can get to the server's HTTP endpoint, either straight over the network or by way of an MCP tunnel, the server qualifies. If it can do neither, this route won't work, because the traffic originates on Anthropic's side. The feature with this requirement is the MCP connector.